Re-querying older time windows and dropping repeated `id` values is how a collector catches one late-arriving record in the Claude Compliance API Activity Feed. The record reports that a session in the cloud was deleted. It is timestamped with the deletion time in `created_at`, but it may show up hours or even days after the session's chat was removed by the organization's retention policy or through the Compliance API. That record's activity type is `ccr_session_deleted`.